Text and search queries trickle in as delta events when a Claude Messages API response streams, but web search results behaved differently in the example stream from Claude Opus 5.6. There was nothing to accumulate: the block opened with all results present and closed immediately with `content_block_stop`. A handler therefore finds the results in the `content_block_start` event of the block whose type is `web_search_tool_result`.